# Troubleshooting `/deep-research` and dynamic workflows in Claude Code

Dynamic workflows are JavaScript scripts that orchestrate many subagents in the background, and `/deep-research <question>` is the one bundled with Claude Code.

**You are on Pro and have not enabled workflows.** Pro is the plan where the feature has to be switched on: go to `/config` and use the Dynamic workflows row. Availability covers all paid plans, Anthropic API access, Amazon Bedrock, Google Cloud's Agent Platform, and Microsoft Foundry.

**WebSearch is not available in your setup.** The `/deep-research` workflow requires the WebSearch tool. Its first job is to fan out web searches on your question across several angles, after which it fetches and cross-checks the sources it finds.

**A claim you expected is absent from the report.** The workflow votes on each claim and filters out those that did not survive cross-checking before it returns the cited report. To see what the agents found, run `/workflows`, which lists each phase with its agent count. Drilling into a phase reveals its agents and the findings of each one.

**The report labels a claim as unverified.** The verifier agents could not check that claim, which happens in cases such as a rate limit or an API error. An unverified claim has not been counted as refuted.

**`/workflows` shows a list of runs when you expected a progress view.** Select the run you want and press Enter to open its progress view.

**The prompt is free although the run has not finished.** Workflows execute in the background, so a responsive session is expected. The report appears in the session when the run ends.